**Upgrading a Sonnet executor to 5.6 can strand its advisor**

Consider an application on the Claude API's beta advisor tool that changes its executor (top-level `model`) from Claude Sonnet 5.5 to Claude Sonnet 5.6 and leaves the tool definition untouched. One Sonnet advisor that was valid before is invalid afterward. It works for Claude Haiku 4.5, Haiku 5.5, Sonnet 4.6, Sonnet 5, Sonnet 5.5, Opus 4.6, Opus 4.7 and Opus 4.8 executors. It does not work for Sonnet 5.6, Opus 5.6, Opus 5.5, Opus 5, or any Fable or Mythos executor. The advisor with those limits is `claude-sonnet-5-5`.